Picture a team with a large backlog of product descriptions to send to Claude and no need for an immediate answer to each one. A high volume of Messages requests like this can be processed asynchronously on the Claude API, and doing so cuts the cost by 50 percent. The team would call the following endpoint, which is the Message Batches API:

```http
POST /v1/messages/batches
```